`ant beta:sessions:events stream` and `ant beta:sessions:events send` are the subcommands of Anthropic's `ant` CLI meant for scripts that interact with a Claude Managed Agents session. They take the place of `ant beta:sessions connect`, which requires an interactive terminal unless it is run with `--web`. A script that reads live events opens `stream` before calling `send`, since the stream delivers only events emitted after it opens.